`aws-external-anthropic:ListComplianceActivities` and `aws-external-anthropic:UpdateComplianceSettings` are two separate IAM actions on Claude Platform on AWS. The first lets a principal read the Compliance API Activity Feed, where the `anthropic_access` events of Access Transparency record views of your data by someone at Anthropic. The second lets a principal turn the Compliance API on, and it must be granted on `Resource: "*"`. The `AnthropicFullAccess` policy includes `aws-external-anthropic:UpdateComplianceSettings`.